# Decision Guide: Who Created a Project, Who Can See It, and What Is Attached

The Claude Compliance API answers questions about a project's people and contents in different places. The right field or endpoint depends on the question.

**Is the project open to the whole organization?** Read `is_private` in the project's details. If it is false, all organization members can see the project. If it is true, only the creator and specified collaborators have access. Projects with `is_coordinated` set to true, which are those whose conversations are remote sessions, always report `is_private` as true.

**Who has been granted access?** The flag names nobody, so call the collaborators endpoint. It lists three kinds of entry on a project: users, groups and organization-wide grants.

```
GET /v1/compliance/apps/projects/{project_id}/collaborators
```

**Who created the project?** Read the `user` object in the project's details. It contains the creator's `id`, which is a tagged ID, and the creator's `email_address`. Code that reads it has to allow for null, which is returned when the creator's account has been deleted and also when the creator no longer belongs to an organization the key may read.

**What has been attached?** For a number alone, `attachments_count` in the project's details is enough. For the items themselves, call the attachments endpoint, which lists the files and documents attached to the project.

```
GET /v1/compliance/apps/projects/{project_id}/attachments
```